Lars is reviewing a junior colleague's search wrapper for a museum catalogue. The code accepts anything: a number as the question, zero results requested, even no search indexes at all.

He points to the notebook version of the Python `Retriever` class in the multi-index RAG pipeline from the Claude Academy course on Claude with Google Cloud's Vertex AI. The `Retriever` forwards a query to several indexes and merges their results with reciprocal rank fusion. It is constructed with `__init__(self, *indexes)` and queried with `search(self, query_text, k=1, k_rrf=60)`. The notebook version validates its inputs and raises errors in four cases:

- No indexes are given.
- The query text is not a string.
- `k` is not positive.
- `k_rrf` is negative.

Lars asks his colleague to add the same four checks, noting that the conditions for `k` and `k_rrf` differ.